Overriding the rate limits of a workspace in the Claude API, or removing overrides that are in place, is done one rate-limit group at a time. The request is a `POST` whose path contains the workspace ID and then, after the `rate_limits` segment, a rate limit ID:

```
POST /v1/organizations/workspaces/{workspace_id}/rate_limits/{rate_limit_id}
```

Among the Workspaces endpoints, this one goes by the name Set Workspace Rate Limits.